**My Managed Agents session already runs close to 25 child threads. Will advisor calls push it over, and how do I spot them?**

Advisor consultations won't use up that allowance. In Claude Managed Agents (beta), the threads that carry consultations with the advisor model don't count toward the 25-child-thread limit. You can still see them, since they show up when you list the session's threads. Check two fields to pick one out. The thread's `agent` has the advisor form and names the model you configured. With `claude-opus-5-6` as the advisor, it looks like this:

```json
{"type": "advisor", "model": "claude-opus-5-6"}
```

The second field, `parent_thread_id`, points to the session's primary thread.